Data that can no longer be downloaded or deleted, yet hasn't been removed, is a bad result for an erasure request. Files and message batch results in a Claude Platform workspace end up that way if they're still present at one irreversible step of deleting a workspace-attached user profile. Retrieve what you want to keep and delete what has to go while the workspace is still reachable, and only then archive the workspace.